If you already reach a dev box through a jump host, or with keys held in an SSH agent, Claude Desktop can reuse that setup when it runs Claude Code on the remote machine. The reason is how an SSH session connects. Desktop launches the `ssh` program installed on your own computer, so your SSH config, keys, agent, and jump host all apply. This holds everywhere except in some cases on Windows.